**One analyst's workday, annotated for file check coverage**

File checks are an Inference hooks beta for Claude Enterprise: the organization's AI security server allows or denies certain claude.ai uploads before they are stored or reach Claude. Assume that checks are enforced for this analyst and that every file is under the size limit.

**9:10.** On the train, she attaches a photo to a chat in the mobile app. *Covered.* Chat and project attachments are checked, including in Claude Desktop, the mobile apps and the unified Claude experience. The new version of projects isn't checked, or isn't always checked, and a plain text or code file that the app reads itself is an exception.

**10:30.** She attaches an image from a connector, and it is stored as a file. *Covered.*

**10:45.** Claude fetches a file through a connector, and text syncs into her work from Google Drive. *Not checked, or not always.* Files that Claude sends through a connector fall in the same group.

**13:00.** Claude saves a spreadsheet to her project from the environment where it runs code. *Covered.* A project document that Claude writes there is not included.

**14:20.** Cowork on her laptop, signed in with her account, writes a project document. *Covered*, like one written by Claude Code under the same conditions or one that she saves herself. Cowork and Claude Code as products aren't checked, or aren't always checked.

**16:00.** Her chat continues as a cloud session. *Not checked, or not always.* That also holds for the Files API, Claude Tag, Claude in Chrome, files that Claude moves from a linked computer, meeting content, and files from Slack, Microsoft Teams, Discord or email.